Claude creates artifacts that can be shared, as well as files that open directly in workspaces such as Google Drive. For a travel itinerary, this means the plan can go to travel companions so that the group's input can be collected. Changes can then be made in either of two ways: by editing the file directly, or by returning to the chat with Claude for additional research or revisions.